Which credential does a script need to read daily coding activity per engineer? The question comes from a developer at a parking-payment app company that uses the Claude Platform. He has written the reporting logic but has nothing to authenticate with yet.

The data comes from the Claude Code Analytics API, which reports daily Claude Code metrics such as sessions, commits, and pull requests. It belongs to the Admin API, so it takes a Console Admin API key, recognizable by the form `sk-ant-admin01-...`. An organization admin creates that key on the Admin keys page of the Claude Console, at https://platform.claude.com/keys/admin-keys. The script then sends the key in the `x-api-key` header.

The key has a limit to remember if the company also adopts Claude Enterprise: a Console Admin API key cannot call the Claude Enterprise Analytics API, which uses an Analytics API key created in claude.ai.